Cost reports and per-member spend limits in Claude Enterprise stay out of reach for an Enterprise Admin API key whose only scope is the audit one. To fill the gap, the key takes `read:analytics` for the analytics APIs and `read:spend_limits` for the Spend Limits API. Mixing scopes from different APIs on one key is allowed, so both can sit alongside the audit scope, `read:org_audit`.